# Walkthrough: browsing a skill's directory

The MCP Skills extension (`io.modelcontextprotocol/skills`) offers an optional method, `resources/directory/read`, that lists a directory's direct children. Clients may call it only when the server declares `directoryRead: true`. This request uses protocol revision `2026-07-28` or later and omits `_meta` for brevity:

```json
{
  "jsonrpc": "2.0",
  "id": 4,
  "method": "resources/directory/read",
  "params": {
    "uri": "skill://code-review/references"
  }
}
```

On the server side, the declaration covers every directory in the served skill namespaces, and the server must support all of them. This sits alongside its general duty to serve valid Agent Skills and implement its declared methods, base Resources support included. An invalid directory URI, like an unknown skill or file, yields JSON-RPC error `-32602` (Invalid params). A failure inside the server yields `-32603` (Internal error).

Suppose the result shows a file that was absent when the skill was loaded. The host retained the skill's entry, whose manifest lists the skill's files, and it must limit reads to URIs in that manifest. The new file is off limits until the entry is refreshed with `skills/get`.

The refresh affects approval. A persisted approval binds to the complete set of file URIs and digests, so an added file revokes it, as a changed or removed file would. The host must obtain approval again before loading or executing.

Verification then applies as usual for a skill with a manifest. Each file's raw byte size and SHA-256 digest are checked before use, and the parsed `SKILL.md` frontmatter is compared field by field with the entry's `frontmatter`.